**How to rotate an organization webhook signing secret**

Every organization webhook endpoint (beta, Claude API) has a signing secret that starts with `whsec_`. Your receiver uses it with a Standard Webhooks library to verify each delivery, which carries the `webhook-id`, `webhook-timestamp`, and `webhook-signature` headers defined by that specification. An event shouldn't be trusted until its signature has been verified.

Rotation has no overlap period, so prepare first.

1. **Get the receiver ready to change.** Have a way to load a new secret immediately.
2. **Request the replacement.** Use an Admin API key or a credential with the `admin` organization role:

   ```http
   POST /v1/organizations/webhooks/{webhook_endpoint_id}/regenerate_signing_secret
   anthropic-beta: webhooks-2026-10-07
   ```

   All requests under `/v1/organizations/webhooks` need that beta header. The SDK and the CLI add it themselves, while a raw HTTP call must set it.
3. **Copy the new secret from the response and deploy it right away.** The old secret stops working at once. Everything delivered afterward is signed with the new one, including retries of events that were first attempted before the rotation.
4. **Catch up if the switch was slow.** A receiver that still holds the old secret can't verify new deliveries, and any non-`2xx` reply counts as a failed attempt. Anthropic retries a failed delivery a few times over the next few minutes and drops the event if all attempts fail. A few minutes of rejections can therefore lose events, so check the keys, buckets, or other resources behind your event types afterward.